A `tool_result` that contains `tool_reference` blocks may contain nothing else in the Claude Messages API. Text, an image or a document next to them causes the 400 error `cannot be mixed with other content`. In a running result (`status: "running"`) or a late result (one that follows an earlier result of the call), the error is ``a `tool_result` that holds a `tool_reference` block`` instead. Answer such a call once, with a final result after the tool has finished, and keep other blocks out.